Holding the Admin role in a Claude organization is not enough to finish provisioning @Claude for Slack: an Admin can look at the setup but not complete it. The job belongs to someone who is an Owner in that organization. A team adopting the On-Call Kit therefore has to ask an Owner, who carries out Claude Tag setup at claude.ai/admin-settings/claude-tag.